While reviewing a colleague's pull request, a tech lead at a design agency notices that the redirect address for the Zoom install appears on only one of the app's two clients. He asks whether the other was forgotten.

The code matches the Zoom Rivet multi-client example in the Zoom plugin's rivet-sdk skill, in Anthropic's knowledge-work-plugins repository. There, only the `TeamChatClient`, the client used for Team Chat API lookups, is given `installerOptions`:

```javascript
installerOptions: {
  redirectUri: process.env.RIVET_REDIRECT_URI,
  stateStore: process.env.RIVET_STATE_STORE_SECRET,
},
```

`redirectUri` is set from `RIVET_REDIRECT_URI`, and `stateStore` from `RIVET_STATE_STORE_SECRET`. The `ChatbotClient`, which handles chatbot commands, is constructed without `installerOptions`; it takes only `clientId`, `clientSecret`, `webhooksSecretToken` and `port`. The split is consistent with the pattern's operational notes, which say to complete the Team Chat OAuth install flow against the Team Chat client's port, `TEAMCHAT_PORT`.